Nested skill loading changed in Claude Code 2.1.325 for plugins given with `--plugin-dir`. The `.claude/skills` folders inside those plugins no longer load from a session that was started above them. To have those skills load, start Claude Code in the plugin folder instead.